**Q: My instinct is that whichever agent builds a feature should also write that feature's tests. Am I right, or is that just laziness on my part?**

You're right, by Anthropic's account. Its article "Building multi-agent systems: When and how to use them" says an agent handling a feature should also handle that feature's tests, because it already possesses the necessary context. This is an instance of context-centric decomposition, which divides work along context boundaries instead of by type of work, and which the article describes as usually effective. The general rule it gives is that work should only be split between agents when the context can be truly isolated.